Rate limit inheritance for a Claude workspace works per limiter, so one group can be partly overridden. A workspace might set its own `requests_per_minute` and `input_tokens_per_minute` while keeping the organization's `output_tokens_per_minute`. The Rate Limits API endpoint `/v1/organizations/workspaces/{workspace_id}/rate_limits` shows this by omission when called without `include_inherited=true`. The group is present in the response, but the limiter with no workspace override is missing from the entry's `limits[]` list.